**A member says an upload was refused, yet my Inference hooks server has no record of it. Did we drop a request?**

Possibly not, since some files never produce a file frame. Three situations lead there:

- Anthropic refuses the file without sending a frame, for example when it's over your size limit.
- Anthropic lets the file proceed with no frame, for example when a file check doesn't cover it.
- Anthropic has to send content but can't read the file. It sends no frame, and your organization's **Failure handling** setting decides what happens to the file.

The first case fits a refusal with nothing in your records, and the third can too, depending on that setting. Your AI security server sees only some uploads. File checks are in beta, and Inference hooks are available only to Claude Enterprise organizations.